Sofia designs an internal helpdesk tool and cares mostly about how its cards look and how its commands respond in Zoom's chat. Her colleague Dev needs a video experience embedded in the company's customer app. Both began by asking Claude about Zoom's server framework.

The `rivet-sdk` skill in the partner-built Zoom plugin for Claude has a routing guardrail for both cases. The skill itself covers Zoom Rivet, a server-side Node.js framework. When the user is focused on Zoom Team Chat app cards or command behavior, it tells Claude to chain with the `team-chat` skill, which fits Sofia. When the user needs an SDK embed, meaning the Meeting SDK or Video SDK client runtime, it tells Claude to route to the `meeting-sdk` or `video-sdk` skill, which fits Dev.